When server tools are used alongside structured outputs in the Python or TypeScript SDK for the Claude API, call `messages.create()` and take the JSON from the last `text` block at `end_turn`. The SDK's parsing helper looks at the first `text` block, which makes it the wrong choice there. That helper also throws on truncated JSON and leaves `parsed_output` null for a response with empty `content`. Its name in both languages is `messages.parse()`.